Aiko wrote her own loop for an agent that operates a point-of-sale app. When a click fails, she simply breaks out and sends back the results gathered so far, which leaves the later requested actions unanswered.

Stopping is correct, but silence is not. In a manual loop over the beta computer toolset (`computer_toolset_20260801`) in the Anthropic TypeScript SDK, meaning one built on `client.beta.messages.create()` instead of the tool runner, every computer `tool_use` block needs a result, including one skipped after an earlier failure. She leaves the skipped action unexecuted and answers it with an error result that carries the block's id and `toolset_name`. Here `use` is the skipped block and `results` is her array of `Anthropic.Beta.BetaToolResultBlockParam`:

```ts
const { id: tool_use_id, toolset_name } = use;
results.push({
  type: 'tool_result',
  tool_use_id,
  toolset_name,
  is_error: true,
  content: 'Not executed: an earlier computer action in this turn failed.',
});
```